**Fields of the Cowork monitoring settings**

The Cowork monitoring item in **Organization settings > Data and privacy** (Team and Enterprise plans) has five fields for exporting events through OpenTelemetry (OTel):

- **OTLP endpoint** holds the OpenTelemetry collector URL, such as `https://collector.example.com`.
- **OTLP protocol** sets the transport protocol, `http/json` or `http/protobuf`.
- **OTLP headers** holds authentication headers for the collector, such as `Authorization=Bearer your-token`.
- **Resource attributes** lists OTel resource attributes attached to exported events, such as `deployment.environment=prod,team=platform`.
- **Content capture** is optional and selects content that events carry in addition to metadata, such as **Tool inputs**.